**Trimming my Claude moderation prompt. The last line about markdown and code fences seems like fluff. OK to delete?**

Keep it if you parse the way Anthropic's Python moderation examples do. They hand Claude's reply text straight to the JSON parser with no cleanup step in between:

```python
text_block = next(block for block in response.content if block.type == "text")
assessment = json.loads(text_block.text)
```

That works only when the text is bare JSON, so the prompts carry two formatting instructions. One introduces the response template with "Respond with ONLY a JSON object, using the format below:", and the other closes the prompt: "Do not include markdown formatting or code fences in your response." Both the binary `moderate_message` example and the graded `assess_risk_level` example, which call `claude-haiku-4-5-20251001`, include these lines.